Ingrid is documenting her company's Claude Code rollout, in which managed settings force everyone to log in through a gateway. A colleague asks her what happens with analytics in the stretch between launching the program and finishing login, and she doesn't want to guess.

The answer depends on the version. Claude Code 2.1.247 (August 26, 2026) changed analytics to stay off from startup, not only after login, when managed settings force gateway login or a custom OAuth deployment is configured.

A later release revised part of this. Claude Code 2.1.251 (August 28, 2026) changed analytics to no longer turn off before sign-in solely because managed settings force gateway login or cannot be read; they stay off once signed in to the gateway or via `DISABLE_TELEMETRY`. Ingrid runs `claude --version` to learn which behavior applies.